Gareth, an endpoint engineer at an insurance broker, keeps every desktop setting in version-controlled files and would rather not click through a form to give Claude access to mail and SharePoint.

Administrators who manage Claude Desktop on 3P configuration through JSON or a plist directly can add the Anthropic-hosted remote Microsoft 365 connector as an entry in `managedMcpServers`:

```json
{
  "name": "m365",
  "url": "https://microsoft365.mcp.claude.com/mcp",
  "transport": "http",
  "oauth": {
    "clientId": "DESKTOP_CLIENT_APPLICATION_ID",
    "tenantId": "DIRECTORY_TENANT_ID",
    "scope": "api://07c030f6-5743-41b7-ba00-0a6e85f37c17/access_as_user offline_access"
  }
}
```

For `clientId`, Gareth enters the Application (client) ID of the desktop client app registered in the company's Entra tenant. For `tenantId`, he enters the Directory (tenant) ID. The ID in `scope` identifies Anthropic's connector app. FedRAMP and GovCloud deployments use a different connector URL and a different app ID in the scope string, both provided by the Anthropic representative.